A GL-to-subledger reconciliation, as the `reconciliation` skill in Anthropic's finance plugin (anthropics/knowledge-work-plugins) describes it, compares the balance of a general ledger (GL) control account to the detailed subledger balance. The skill names six common pairings. Accounts receivable is compared with the AR subledger aging and accounts payable with the AP subledger aging. Fixed assets go against the fixed asset register, inventory against the inventory valuation report, prepaid expenses against the prepaid amortization schedule, and accrued liabilities against accrual detail schedules.